**Q: Which headers should I send when creating a Claude Tag Bundle credential over plain HTTP? I'm not sure which version and beta values go with it.**

A call to the beta Claude Tag endpoint `POST /v1/organizations/claude_tag/bundles/{bundle_id}/credentials`, which adds a secret for an outside service to a Bundle, can follow this set of four headers, shown as curl flags:

```bash
-H 'Content-Type: application/json' \
-H 'anthropic-version: 2026-10-21' \
-H 'anthropic-beta: experimental-claude-tag-2026-10-21' \
-H "Authorization: Bearer $ANTHROPIC_API_KEY"
```

The content type marks the body as JSON, the version value is `2026-10-21`, and the beta value is `experimental-claude-tag-2026-10-21`. Your Anthropic API key goes in `Authorization` as a bearer token. Keep that header separate from any `Authorization` header listed inside the body's `auth.headers`, which belongs to the credential being stored for the outside service.